Results first, commentary second is the order to restore when one `user` message holds both an async tool's late result and other blocks. Take a Claude Messages API message that opens with an image and then carries the late result, which is a `tool_result` for a call answered earlier with `status: "running"`. The image can stay in the message, but the message's `tool_result` blocks have to be shifted in front of it. That edit addresses the 400 error `` `tool_result` blocks must come before other content `` for this layout.